**Helm setup, run in full for each additional cluster**

The Helm setup is the procedure that brings a new cluster into an existing Claude Enterprise MCP tunnel. Follow it from start to end, working from a new directory, and use the `gateway.replicaCount` chosen for that cluster so that all installs total at most three tunnel clients. Some steps differ when the tunnel already exists and you are adding another install, and the Helm setup marks each of those steps.